A procurement manager has a renewal call with a logistics software vendor this afternoon. On her desk are the contract signed two years ago and a new proposal, and she has been flipping between the two with a highlighter, trying to work out what changed and what she can push on.

Claude Cowork fits this job. Claude Academy describes it as the "Prep the vendor negotiation" use case, an Operations task that takes about 10 minutes. She gives Cowork the current agreement and the renewal proposal, and it produces talking points, a statement of her leverage, and a redline summary, meaning a clause-by-clause account of what the vendor wants to change. She puts both documents in one working folder, asks Cowork to compare them and write a one-page negotiation brief, and carries that page into the call.